Registering a product with Anthropic so that people can approve it with their Claude accounts is a task for an Admin in the developer's Claude organization, working in the Claude Console. Completing it gives the product a client ID. The registration itself is called an OAuth app, and it is how a product takes part in Claude Platform OAuth, a prerelease service whose endpoints and parameters can change during the beta.